An organization that plans to serve the Claude for Microsoft 365 add-in, or Claude Code running outside Claude Desktop, should know that two Enterprise Admin Console connections won't cover them: the add-in is unable to connect through either, and standalone Claude Code ignores both. In Claude Desktop 3P itself, both need version 19.9903.0 or newer. The two connections are Claude Models on Google Cloud (Anthropic managed) and Claude Platform on AWS.